`claude-opus-5-6`, the ID of Claude Opus 5.6, is itself a pinned snapshot and does not resolve to some other ID. All dateless Claude IDs, the form used from the 4.6 generation on, work this way, and the Claude API alias for such a model simply repeats its ID. Models before the 4.6 generation follow a different pattern: their alias is a convenience pointer, and it resolves to the model's dated ID.